A team on Claude Platform on AWS that picks a model for changing system instructions mid-session does not need separate checks for the Messages API and Managed Agents, because the supported model list matches across the two. Only the mechanism differs: a `role: "system"` entry in `messages` for the Messages API, and a `system.message` event for Managed Agents. Both are forms of mid-conversation system messages, and both are available on that platform.